The Brand Voice plugin's listing in the Claude marketplace names new hire onboarding as a use case. It describes a new sales or marketing hire who needs to start producing content immediately. With Brand Voice, the listing says, that person can generate on-brand content from day one, instead of shadowing senior teammates for weeks to absorb the brand voice, because Claude already knows how the company sounds.